**Briefing: skill organization in Claude Code plugins**

**Scope.** This briefing summarizes guidance on skills from the component-patterns reference, which belongs to the plugin-structure skill in Anthropic's plugin-dev plugin. In each pattern covered here, a skill is a directory under `skills/` that holds a `SKILL.md` file.

**How a skill activates.** Claude Code loads a skill when the task context matches the skill's description. Other component types have different triggers: matching hooks are called when an event occurs, and a tool call is forwarded to an MCP server when it matches that server's capability.

**Topic-based organization.** Each skill covers one specific topic. The examples include `api-design`, `error-handling` and `testing-strategies`, and each is shown with a `SKILL.md` alone. The reference recommends this pattern for knowledge-based skills, for educational or reference content, and where applicability is broad.

**Tool-based organization.** Each skill addresses one tool or technology. In the examples, `docker` adds a `references/` folder to its `SKILL.md`, `kubernetes` adds `examples/`, and `terraform` adds `scripts/`. The pattern fits tool-specific expertise, complex tool configurations and tool best practices.

**Workflow-based organization.** Each skill covers a complete workflow, as in `code-review-workflow`, `deployment-workflow` and `testing-workflow`. The reference suggests it for multi-step processes, company-specific workflows and process automation.

**Summary of units.** The unit of division is a subject in the topic-based pattern, a technology in the tool-based pattern, and an entire process in the workflow-based pattern.